A game studio's localization-QA agent on the Claude API opens hundreds of dialogue files per run and truly needs old file contents removed to stay within the context window. Its current setup clears a little on almost every turn. With context editing, which clears old tool uses or thinking on the server, each pass rewrites the cached conversation, so small frequent clears keep paying for cache writes. Two settings make the configuration friendlier to the cache. First, the trigger goes high enough that clears stay infrequent and arrive in a few large batches. Second, `clear_at_least` sets the minimum that a clear must remove; a clear that would remove less is skipped, since it would not be worth the cache write. Even tuned this way, context editing is for making room, not for saving money.